Someone contributing to a Ruby climbing-gym scheduling bot reads a chat message's speaker and text inside a method whose types are declared in a separate signature file. With the SDK upgraded, the declared message type offers neither attribute.

That file is RBS, and Ruby SDK v2 for Claude API version `2026-10-21` changes which name belongs in it. A value typed `Anthropic::MessageParam` has no `role` or `content` in RBS. The alias `Anthropic::Models::message_param` is the replacement: it now stands for the union of the user, assistant, and system message classes.

```rbs
def log_turn: (Anthropic::Models::message_param message) -> void
```

The alias is not new, and it previously meant the hash form of a message, so signatures that already use it deserve a second look. Beta messages use `Anthropic::Models::Beta::beta_message_param`.